Sometimes an agent should go no further until the user has replied. In a Claude API agent, the harness (the code that handles Claude's tool calls) can hold the loop when it recognizes the call as a request for input, and an action-specific tool gives it that recognition. Claude Code works this way: its agent loop stays blocked until an answer arrives, through a dedicated tool for asking questions.